**I'm automating our EFS rollout and hit `baa_confirmation_required` on one org and `workspace_policy_violation` on another. Can I fix these by tweaking the request body?**

Each one calls for an action outside the attach request. These codes show up in `error.details.error_code` when you attach a customer-owned bucket through the Admin API for Enterprise Frontier Safeguards (EFS, beta).

`baa_confirmation_required` is returned because that organization has a Business Associate Agreement (BAA). Go to the Claude Console, turn on EFS there, and select the checkbox about protected health information.

`workspace_policy_violation` says the organization's own policy refuses what you asked for. One example is a policy that requires Anthropic Human Review, which is always off with EFS. Change the policy first.